Automatic analysis after every file edit, the feature called Agentic Analysis, is available only to organizations on SonarQube Cloud whose admin settings have those features enabled. The general prerequisite is broader: a SonarQube instance of any of three types, whether Server, Cloud or Community Build. These are the requirements for SonarSource's SonarQube plugin in the Claude plugin marketplace.